A comment containing `@claude`, posted on a GitLab issue, merge request or review thread, can start a pipeline job when the team has chosen that event as a trigger. Once started, the job gathers context from both the discussion thread and the repository, turns it into prompts, and launches Claude Code. This flow is the event-driven orchestration of Claude Code for GitLab CI/CD, an integration in beta.